**Q: Could you give me a concrete case where the AI policy monitor suggests a change without calling it mandatory?**

The `policy-monitor` skill in the ai-governance-legal plugin (anthropics/claude-for-legal) calls that an ADVISABLE update, and it offers an illustrative example. A policy says "we use AI to improve our products and services." An AI Impact Assessment then approves an AI feature for customer support drafts. According to the skill, the policy technically covers the feature but is vague. More specific language is advised so that customers know what they are interacting with. ADVISABLE applies where a practice is defensible without a policy update but cleaner with one.